# Worked example: asking Claude Tag about a Vercel deployment

A team discusses its releases in a channel where they mention `@Claude` through Claude Tag. Their admin has just saved the Vercel connector, the link that lets Claude check Vercel deployment status and logs in any channel where it is on. This channel is one of them.

The admin does one more thing first. On the **Skills and plugins** tab of the Claude Tag admin settings, she adds the Vercel plugin from Anthropic's plugin marketplace. The connector provides access to Vercel, and the plugin is its companion so that Claude knows how to call the API.

A developer, Rami, has a thread about a release that he opened before the connector existed. Because that thread is an existing one, he names the service in his request:

```text
@Claude use Vercel to check the status of our latest deployment
```

His colleague Ines starts a fresh thread in the same channel later that day. New threads pick up the connector on their own, so she has no extra step to take and can simply ask:

```text
@Claude check the logs for the latest deployment
```

Neither of them pastes a token into the thread. For both requests, the Vercel credential is supplied by the Agent Proxy, the component that injects it at the network boundary, outside the sandbox.